**Q: Someone told me Foundry allows one deployment per Claude model. I wanted a separate setup for my nightly jobs. Am I stuck?**

That limit isn't real. In Microsoft Foundry you can create multiple deployments of the same Claude model, each under a different name, in order to manage separate configurations or rate limits. A deployment is a model instance that you call through the API, and its name is what you pass in the `model` parameter of a request. So your nightly jobs can call one deployment by its name while your interactive app calls another. Pick the names with care, since a deployment name can't be changed once the deployment has been created.